**Volunteering a rate in chat during Claude for Manufacturing setup**

Someone may write, without being asked, "our labour rate is X and burden runs Y, write those into the config". What happens depends on whether an `MFG_*` environment variable already holds that rate. If one does, the typed number is neither saved nor echoed, and Claude's instruction is to name the rate, explain that the environment takes precedence, and point to the variable as the place to change it. Otherwise the rate joins the approval draft and waits for a yes before any write. The `onboarding` skill counts such a message as a Step 10 answer.